Does `claude-mythos-preview` accept a request to summarize a conversation at a time that the application picks? Yes, and so do `claude-mythos-5-2`, `claude-mythos-5-1` and `claude-mythos-5`. On the Fable side, `claude-fable-5-2`, `claude-fable-5-1` and `claude-fable-5` accept it. Those four Mythos models and three Fable models are the ones in their families that support on-demand compaction, the Claude API beta invoked with `"compaction": {"type": "summarize"}` and the `compact-2026-09-04` header.